**Q: A teammate shared a skill with me in Claude. It shows up under "Shared with you," but it isn't doing anything, and I can't find a way to tweak it. Is something broken?**

Both behaviors are expected. In a Claude Team or Enterprise organization, a skill or plugin that another user shares with you stays off until you choose to enable it. Turn it on and you can use it.

Shared items are also view-only. Recipients can enable and use a shared skill or plugin but can't edit its contents. If you want something changed, ask your teammate: when the owner saves a new version, you get the update automatically at next use.